Tomasz, a backend developer, installed a customization that intercepts the tool calls his coding assistant makes. Afterward, one of the assistant's modes refused to start. He gave up on it, and now he wants to know whether he still has to choose between the two.

In Claude Code, the customization is a mod, and the mode is Code Mode. Earlier, Code Mode refused to start when an installed mod hooked tool calls. Claude Code 2.1.327 changed that: Code Mode no longer refuses to start for this reason. On that version Tomasz can keep his mod installed without it blocking Code Mode from starting.

One limit remains. An administrator can still keep Code Mode off in managed settings. If Tomasz works under such settings and Code Mode stays off, the decision belongs to his administrator, and the change about mods does not override it.